**Q: Our API needs a key in a custom header, so stripping it breaks things. Can Claude Tag's self-hosted Agent Proxy just mask it for Anthropic?**

It can. The proxy, in public beta for self-hosted environments, sends Anthropic a check describing a request before forwarding it. You can set it to put `redacted-by-agent-proxy` in that check in place of a header or query value. The host and your request hook, if you installed one on the proxy's machine, still get the real value.

Redaction has limits. It is best effort for query values, and it doesn't apply to request paths or to GitHub traffic the proxy relays to Anthropic. Forwarded requests are unchanged, so in a request to one of Anthropic's own hosts, the real values still reach Anthropic or the provider serving the site.